# Troubleshooting: checking how a Managed Agents session on Amazon Bedrock is configured

**Situation.** You need to confirm which agent settings, tools, skills and IAM roles a Managed Agents session on Amazon Bedrock has.

**Approach.** Retrieve the session with the beta Claude API endpoint Get Session (Amazon Bedrock), `GET /anthropic/v1/sessions/{session_id}`, and work through the checks below. The values quoted come from the endpoint's example response.

**Check the agent.** The session carries its agent configuration inside `agent`. Compare `id` (prefixed `agent_` in the example), `name` and `version` with what you expect, then read the `system` text. The object also includes `description`, `model`, `mcp_servers`, `multiagent`, `skills`, `tools` and `type`, which is `agent`.

**Check the tool permissions.** Open `agent.tools`. The example has one entry:

```json
{
  "configs": [],
  "default_config": {
    "enabled": true,
    "permission_policy": {
      "type": "always_ask"
    }
  },
  "type": "agent_toolset_20260401"
}
```

The policy is nested: within the entry, the value `always_ask` is at `default_config.permission_policy.type`. The `configs` array is empty in this case.

**Check the skill path.** The example's `agent.skills` array has a single item of type `sandbox_path` whose `path` is `/opt/company-skills`. Confirm that yours lists the path you intended.

**Check the roles.** These live at the top level, outside `agent`. `execution_identity` is an `aws_role` with a `role_arn`, while `created_by` is a `role_actor` with an `arn` and a `role_id`. In the example, both ARNs are `arn:aws:iam::111122223333:role/ExampleRole`.